By default, Claude Code favors its task-tracking tools, `TaskCreate`, `TaskGet`, `TaskList`, and `TaskUpdate`, and leaves the session checklist tool switched off. To bring the checklist tool back in a session that has the task-tracking tools, use this setting:

```
CLAUDE_CODE_ENABLE_TASKS=0
```

The tool that this value re-enables is `TodoWrite`, which manages the task checklist for the session.